Net terms, late fees, taxes and price escalation are the four things to examine in a contract's payment terms. A force majeure clause calls for three checks, on its scope, on notification and on termination rights. Insurance provisions also get three: coverage requirements, minimums and evidence of coverage. Claude works through these points when it follows review-contract, the skill for reviewing contracts against a playbook in Anthropic's Legal Productivity Plugin.